What goes out of date in a legal skill is the artifact it ships, so specific deadlines, forms, thresholds or rule text can expire even when the doctrine behind them holds steady. Only content like the elements of promissory estoppel (a doctrine's text) or the FRCP discovery timeline shape (a framework's structure) qualifies for the slowest-moving label, and doubtful cases do not. Anthropic's legal-builder-hub freshness guide, in the claude-for-legal repository, therefore tells authors to set this `SKILL.md` value only rarely:

```yaml
freshness_category: stable
```